Proactive automation, as opposed to automation that is only reactive, is what one working media agency was starting to see in practice, according to Anthropic's case study of it. The trigger was a change in the state of work tracked in Notion. CTO Ben Vincent described the mechanism: "We use actions. We get them to look at the Notion boards, and when something is happening it fires off to Claude." The agency was Brainlabs, and the feature doing the firing was Managed Agents running inside Notion.